Data engineer Lucía tries to total each person's Claude usage by joining terminal and desktop telemetry on `user.id`. The join returns no matches, though she knows colleagues use both.

The attribute means different things by client when sessions sign in through the Claude apps gateway. In terminal Claude Code sessions, `user.id` holds the `sub` (subject) claim that the identity provider issues for the user. On Claude Desktop and Cowork exports, `user.id` is an anonymous identifier, not the subject. Those exports carry the subject under `enduser.sub`.

Lucía changes the query to match `enduser.sub` from Desktop and Cowork against `user.id` from terminal sessions. That covers one user's terminal, Desktop and Cowork usage together, and it keeps working after an email change because the subject stays the same. Getting `enduser.sub` on Desktop and Cowork telemetry requires Claude Code v2.1.274 or later on the gateway server.